**Leaving your desk during a browsing task**

Suppose you begin a task at your computer, Claude starts working in a browser, and you need to step away. You can keep directing that work from your phone or from the web, provided you leave the Claude Desktop app open. This is how browser use in Claude Cowork carries across surfaces. Steering from web or mobile requires Cowork access there: Pro, Max, or Ultra, Team (in beta), or Enterprise with an owner's enablement.